The pin on a plugin in the Claude Enterprise Plugins API holds the plugin to a chosen version, and it decides what happens to new uploads. On a plugin that is not pinned, a new version is normally served to members as soon as it is stored, and when content scanning is on, members can lose the plugin. On a pinned plugin, the upload is stored but not served until someone chooses it as the served version.